**My MCP server can export big reports. I've seen "MCP task" mentioned in Claude Code. What is that, and do I need a particular version?**

An MCP task is a long job that a Model Context Protocol (MCP) server carries out on its own side, using the MCP tasks extension. A report export like yours is a typical case, and a build is another. The server does the work itself. Claude Code supports MCP tasks from v2.1.304 onward, so an older install won't get them. The version alone isn't enough, though: the server must support tasks, the session has to be a kind that gets them, and the server still chooses on each call whether to start one.